An agent that carries an issue all the way to a merged pull request may hit a failing CI run or a reviewer's comment partway through. Recovering from both, and steering the agent over several turns, is the lesson of one Claude Managed Agents tutorial in the anthropics/claude-cookbooks repository. Its workflow of issue, fix, PR, CI, review and merge uses a mock `gh` CLI. For work against a real repository, a sidebar replaces the file mount with a `github_repository` resource. The notebook is `CMA_orchestrate_issue_to_pr.ipynb`.